**Letting a contract reviewer start background runs, and nothing else**

To give a Claude Managed Agents (beta) agent the ability to launch workflow runs without also letting it delegate to subagents, two settings have to be addressed, because delegation is on unless you disable it. The Python definition below enables `workflows`, disables `subagents`, and places both under the type that supports them, `multiagent_20261001`. Amazon Bedrock doesn't provide that type.

```python
agent = client.beta.agents.create(
    name="Contract Reviewer",
    model="claude-opus-5-6",
    system="Review one or two contracts yourself. Use a workflow run for larger batches.",
    tools=[{"type": "agent_toolset_20260401"}],
    multiagent={
        "type": "multiagent_20261001",
        "workflows": {"type": "enabled"},
        "subagents": {"type": "disabled"},
    },
)
```